**The response hides an attestation you have on record**

Read `status` first when the Compliance API's Security posture endpoint gives a `null` `attestation` despite a newest stored `attested`, `changed`, or `renewed` activity. Values of `exceeds_baseline`, `matches_profile`, or `passed` under an accepted risk are Expected and get a placeholder record. For a Completed attestation, anything other than `not_attested` or `failed` with `null` `current_value` is Expected and leaves nothing to compare, unless a failing check may be displayed as Passed. What no earlier row explains is probably a clearing, so keep a placeholder and flag it once. These are decision-table rows 9, 7, and 15.